A startup founder wants the lower cloud prices that come from promising to keep using the service. She cannot predict what her company will need even six months out, so signing up for a year or three feels too risky.

Archera, a platform for planning, buying and managing cloud commitments on AWS, Azure and Google Cloud, names Guaranteed Commitments as its differentiator. Archera describes a Guaranteed Commitment as a standard cloud commitment that Archera stands behind. By its account, the buyer gets committed-rate savings with a term as short as 30 days instead of a 1- or 3-year lock-in.

The shorter term has a price. Archera says it charges a premium on the Guaranteed Commitments a customer chooses to buy, and only while they are saving that customer money. The founder can compare commitment offers in plain language through the Archera connector in the Claude marketplace.